At an engineering consultancy, the proxy script already sends GitHub traffic straight out, yet the network engineer wants to know whether tools inside Claude Desktop's Code sessions follow that or keep going through the slow corporate proxy.

The relevant managed key is `egressProxyPacUrl`, which points Claude Desktop at the proxy script. Claude Desktop v6.28899.2 (2026-11-19) changed it so that tools in local Code sessions can skip the proxy for GitHub hosts that the script answers `DIRECT` for. The key's help names those hosts. If the script answers `DIRECT` for all of them, every `github.com` subdomain skips the proxy too, which is a wider effect than the listed hosts alone.

Two setups are excluded: the change does not apply on the Claude API, nor in sessions that a Claude apps gateway manages. The engineer should compare the script's answers with the hosts in the key's help.